A plugin marketplace read through the Anthropic Terraform provider is identified by an ID beginning with `marketplace_` (`id`) and a name that stays fixed for its lifetime (`name`). Its RFC 3339 creation timestamp is `created_at`. Ownership and origin appear in `owner` and `source`, the installation default in `default_installation_preference`, and synchronization details in `sync_status`, `last_sync_ended_at` and `last_sync_read_sha`. All nine are read-only, and they appear on every entry of `items` in the `anthropic_beta_plugin_marketplaces` data source.